The `cold-start-interview` skill in Anthropic's ip-legal plugin (claude-for-legal repository) has a path for practices that match none of its standard settings. Its examples include international arbitration, public international law, amicus-only, academic consulting, pro bono panel, tribal court, military justice and maritime. Claude is told to invite the user to describe the practice in their own words, build the profile from that free-form description, and flag which template fields were filled, adapted, or left empty because they don't apply. The skill's stated reason: "A profile built from a forced fit is worse than a sparse profile built from what's actually true."